A person who leaves the Microsoft 365 connector for Claude unused for 90 days has to sign in again with their work or school account, because by default the refresh token lapses after that much inactivity. Day to day, the shorter-lived access tokens, which typically last 60-90 minutes, renew automatically. No password is seen or kept by the connector, and either the user or an admin can cut off access whenever needed in Microsoft Entra ID. To change the 90-day period, an organization sets a token lifetime policy in Entra ID.